**Claude's own Snowflake access versus members' personal connectors**

When Claude queries Snowflake from a channel, no member's login is behind the request: Claude uses a credential of its own, and the request goes to Snowflake's HTTP API. That is how the Snowflake connector in Claude Tag works. Members' personal claude.ai connectors are a different thing, and they should not be confused with this connector.